Arjun's chart skill worked on his laptop only, because he had typed his own home folder into the script's path. Teammates who install the skill keep it somewhere else. A custom skill is a folder with a `SKILL.md` instruction file and optional scripts, and it has a portable way to name its own location.

In `SKILL.md`, he writes the script's path with `${CLAUDE_SKILL_DIR}`:

```markdown
Run `python3 ${CLAUDE_SKILL_DIR}/scripts/render.py` to draw the chart.
```

Claude Code and Cowork replace `${CLAUDE_SKILL_DIR}` with the skill's folder when the skill loads, so the path resolves wherever the skill is installed. Despite its look, it is a placeholder in the skill text and not an environment variable. For chat on claude.ai, Arjun should also keep the path readable relative to `SKILL.md`, such as `scripts/render.py`.